`rejected` in `programs.efs.status` (C#, Go: `Programs.Efs.Status`) on a customer's user profile tells a platform to move that customer's traffic off Enterprise Frontier Safeguards (EFS). A different reading calls for a different step: if an EFS feature the platform relies on is `inactive`, and the platform didn't remove the customer's eligibility mark, it asks its Anthropic account team. Neither response applies to a customer who gets zero data retention (ZDR) instead of EFS. For that customer, the platform follows the rules for stopping ZDR.